When an organization wants to know how widely its people have adopted Claude and how engaged they are, and wants to retrieve those figures with code, the tool is the Analytics API. The metrics that it supplies are aggregated for the organization. This API is part of the Claude Enterprise plan, as one of its additions beyond Team.